**Forum thread: are Agent Skills overkill for one person?**

> I work alone. I have a document template, a small data pipeline and some deployment conventions that I keep pasting into prompts for `claude-opus-5-6`. Are Agent Skills on the Claude API only meant for companies?

**Accepted answer**

They serve both. Organizations use Skills for brand formatting, for notes and reports built on company templates, and for in-house analytical procedures. Your list matches the personal uses closely: custom document templates, specialized data pipelines, and conventions for code generation or deployment. A custom Skill is a directory with a `SKILL.md` file and any supporting files, uploaded once and then listed in the `container` parameter of a Messages API request that enables the code execution tool.

Three things to know before you split your material into Skills:

- **Size and count.** An upload is capped at 30 MB, adding up every file uncompressed, so keep bulky sample data out of the pipeline Skill. One request can list up to 20 Skills, which leaves plenty of room for your three.
- **Edits.** You change files by creating a new version, and each version stands alone as a complete snapshot. If you upload only the template you edited, the other files are absent from that version. Keep the full directory on disk and send all of it each time.
- **Cleanup.** The Python SDK call below removes a Skill, and every version of it goes at the same moment.

```python
import anthropic

client = anthropic.Anthropic()
client.skills.delete(skill_id="skill_01AbCdEfGhIjKlMnOpQrStUv")
```